**How to change the system prompt in the claude-quickstarts Docker self-hosted sandbox demo**

The demo in `managed-agents/self-hosted-sandboxes/docker` of the anthropics/claude-quickstarts repository keeps its agent in `agents/sandbox-demo.md`. These steps create that agent and then update its instructions. They need the `ant` CLI 2.0 or later, with `ant auth login` run once or `ANTHROPIC_API_KEY` exported in the shell.

**1. Create the agent.** Run this from the demo's directory:

```sh
ant apply .
```

For the agent file, `ant apply` sends the YAML frontmatter (the settings block at the top) as the configuration and everything below it as the system prompt. It then records the agent's ID and version in `claude-lock.json`.

**2. Read the current prompt.** The text under the frontmatter is short:

```text
You are a demo assistant running in a self-hosted sandbox: a fresh Docker
container per session with bash, ripgrep, git, curl, and jq. Your working
tree is /workspace and it persists across the messages of one session.
```

From this, Claude learns its role as a demo assistant, the five programs in its container, and the location and lifetime of its working tree. A file written to `/workspace` is still there for the next message of the same session, while each new session gets a fresh container.

**3. Edit the text.** Change the prose in `agents/sandbox-demo.md`, for example by adding a sentence about the task the assistant should handle.

**4. Apply again.** Running `ant apply` once more publishes a new version of the same agent. An edit to the frontmatter is published in exactly the same way.